**Private addresses, proxies and WebSocket watches**

Behind a proxy, it is up to the proxy to stop a Claude Code WebSocket watch from reaching a cloud-metadata, link-local, or private address, since the address the proxy finds goes unchecked by Claude Code. What Claude Code does deny is a URL pointing at one of those address types, or a hostname that your own machine resolves to one. These checks apply to WebSocket watches opened with the Monitor tool.